**MCP App display modes**

Display modes determine where an MCP App, an interactive interface for Claude conversations, appears. An MCP App can show inline in the conversation as a card or a carousel, in a side panel beside the conversation, or full screen. Each placement suits different content and carries its own constraints. The side panel isn't available in every organization or conversation.